Last night an agent mislabeled several tracks in a DJ's desktop music library, and its developer wants to replay what Claude Sonnet 5.6 saw. She goes looking for an Anthropic-side archive of the session's screenshots and for a hosted machine to inspect.

With computer use, the client-side tool for desktop control by screenshot, mouse and keyboard, neither exists. Anthropic processes the screenshots and action requests in real time, but it does not host the environment and does not retain the data. The desktop is the sandboxed virtual machine or container that her own application provides.

A replay has to come from her side. Her agent loop, built on `computer_toolset_20260801`, already handles every `tool_use` block and every image returned for `screenshot` or `zoom`, so it can save them as it goes.